A film production company licensed Claude Desktop access for its editors only, yet a freelance runner with a company login received a full configuration. The developer's quick fix was a list of approved email addresses in the settings service.

That service, a bootstrap server, must authorize callers as well as authenticate them. A verified token proves who the caller is, not that the caller is entitled to a configuration. Before responding, the server checks the caller's identity claim against the directory, and it returns `403` when the token is valid but the caller is not entitled.

The email list is the wrong fix. A bootstrap server should not authorize on `email` or `preferred_username` alone, because those claims are mutable and may be absent for guest or external-identity users. A stable claim, such as `oid` in Microsoft Entra ID, identifies the user more reliably.